In the Claude Cookbook's retrieval augmented generation (RAG) example from July 2, 2024, a chunk's heading is embedded along with its body text. The string starts with `Heading:` and the heading, then has a blank line, then `Chunk Text:` and the content. The unmodified chunk records are kept as metadata, so a search result leads back to the original record. The Python method that applies the format below to each item is `load_data` on the guide's `VectorDB` class.

```python
f"Heading: {item['chunk_heading']}\n\n Chunk Text:{item['text']}"
```